Getting into a Claude artifact after receiving an email invitation (a beta feature that Pro, Max, Ultra, Team, and Enterprise users can send) requires a web browser and a Claude sign-in under the same address that received the message. A bookmark, or the link in that message, brings you back on later visits. The first visit takes two clicks around the sign-in: "View invitation" in the email from Claude, followed by "Accept and open."